**Short one: we reverted self-hosted Claude Managed Agents to 0.16 and the server refuses to come up. We use grants. Related?**

Very likely. Workload authorization grants (WAG), the beta feature that lets your server get an OAuth access token for each agent, are absent from release 0.17 and every release before it, and that includes 0.16. A server on one of those releases can't start if `agent_identity.wag` is set.

Check the configuration that the old release loads, and remove `agent_identity.wag` from it. Limit that cleanup to the setting: leave in place each `wag` credential whose API record you saved before the rollback, along with its vault, even though this release has no grants.